# How to test an MCP App's app tool in Claude and watch the messages

App tools are tools that an MCP App registers in its view (one rendered instance of the app's UI in Claude) so that Claude can change what is on screen. These steps test an `add_item` tool, titled **Add item**, in a shopping list app built with the MCP Apps SDK, `@modelcontextprotocol/ext-apps`.

1. Add your server to Claude as a custom connector, and use Claude on the web.
2. Start a new conversation with the unified Claude experience, which combines chat and Cowork. A message box that offers a choice of **Chat** or **Cowork** means your account doesn't have it. On a Team or Enterprise plan, the person to ask is an Owner or Primary Owner, who controls the **Chat and Cowork unified** setting in **Organization settings > Capabilities**.
3. Set the permission setting in the message box to **Manual**.
4. Open developer tools. In Chrome, show the **Verbose** log level, because the SDK writes the protocol messages between the view and Claude with `console.debug`.
5. Ask Claude to open the app, naming your connector in the message. Request nothing else yet.
6. Send a second message that asks for the change, such as adding milk.

Steps 5 and 6 must be separate messages. When the first view opens in a conversation, Claude gets that view's tools with your next message. A single request such as "open my shopping list and add milk" therefore leaves Claude with no app tools to find.

A working setup shows an approval prompt for **Add item**, and milk appears in the view once you allow it. App tools aren't available in every organization or conversation, so the account you test with may not have them.